`session.status_idle` is an event on the Claude Managed Agents stream that may or may not end a turn. Its `stop_reason` settles the question, and the latest idle event is the one that counts. With `stop_reason.type` equal to `requires_action`, the client loop keeps going; with any other stop reason, it breaks. A `session.status_terminated` event also breaks the loop. In TypeScript:

```ts
if (event.type === 'session.status_terminated') break
if (event.type === 'session.status_idle' && event.stop_reason.type !== 'requires_action') break
```

A session status of `idle`, read with no stop reason, is not enough to call the turn finished.